A payroll run needs its hours summed by type before pay can be checked. One breakdown separates regular hours, overtime, double time, paid time off (PTO), holiday time and unpaid time, and adds them up for each worker, then each crew, then the entire run. That is the totaling instruction Claude receives from payroll-prep, a skill in the small-business plugin that Anthropic keeps in its anthropics/knowledge-work-plugins repository.